**Dropping a rejected `task_budget` and disabling thinking in the same Claude retry: OK?**

*My first request had no `thinking` field and used `server-side-fallback-2026-07-01`. The fallback model rejects my `output_config.task_budget`.*

Each edit is allowed alone, but the combination isn't. In the fallback credit beta, a retry normally has to match the refused request on `thinking`. When that request left the field out, the retry may add this and still redeem the token:

```json
"thinking": {"type": "disabled"}
```

The allowance ends once the retry also leaves out a field that the fallback model rejects, which a token from a `server-side-fallback-2026-07-01` request permits. You have to remove `output_config.task_budget` here, so keep `thinking` absent, as it was in the refused request.